**`thinking_mismatch_allowed` (Claude API, beta)**

`thinking_mismatch_allowed` is how the Claude API records a preserved-thinking prefix failure, meaning the conversation before a replayed `thinking` block changed, when the request sends only the `thinking-binding-controls-2026-08-01` beta header and leaves `prefix_mismatch_behavior` unset. On a request that gets no error, the failure is noted and nothing is dropped. That makes a header-only run useful for locating edits in production traffic. It says nothing about the cost of enforcement, which needs `prefix_mismatch_behavior` to be set.